Two things must both be true before you retire an Amazon S3 bucket, or cut Anthropic off from it, after using it as customer-owned storage in the Enterprise Frontier Safeguards (EFS) beta. This holds for a migration and for a full stop alike. First, nothing in the bucket is still within its retention period, though you shouldn't expect an empty bucket afterward, since certain objects stay. Second, the bucket has dropped off the Claude Console list called **Storage destinations**.